`prompt.context` is the Claude Code engine event that hands a hook the list of instruction files and accepts a changed list in answer. The built-in agents-md mod hooks it, and under the modes `claude-md-or-agents-md` and `claude-md-and-agents-md` it walks `$.fs.ancestors` to find `AGENTS.md` files above the working directory. It answers them as instruction files of kind `project`. Each `@` import becomes its own entry, placed after the file that imports it. Files the engine already holds, matched by path or by content, are left out.